Check A3 of the binder-gauntlet skill (anthropics/life-sciences repository) is the controls check for designed protein binders. It sends positives, such as a natural partner or known binder of the target, and negatives, such as composition-preserving scrambles, through the identical protocol used for the designs. In the skill's order of work for when time is short, A3 comes first. The controls are also run through each new protocol as that protocol is introduced.